**Q: I'd love my Claude Code cloud sessions to compact at the size I prefer without configuring each one. Can it be saved to my account somehow?**

It can, provided you're signed in with a claude.ai subscription. Run `/autocompact` with a size in a terminal, VS Code, Desktop app or claude.ai/code session, and Claude Code stores it on your account for the current model:

```text
/autocompact 500k
```

A few conditions apply. Run the command outside a project thread, in a session where `CLAUDE_CODE_AUTO_COMPACT_WINDOW` is unset. In the terminal or VS Code you also need Claude Code v2.1.340 or later with feature-flag fetching on. Project threads, cloud scheduled tasks and self-hosted sessions won't use the saved size.